CMEK (customer-managed encryption keys) with AWS KMS has one product-specific prerequisite for each Claude product. On Claude Platform, it needs a workspace that retains data. A new workspace is the ideal choice, because existing data stays under Anthropic's key. On Claude Enterprise, the thing to know in advance is that some features turn off or change with CMEK, so an administrator should learn which ones before starting.